# Briefing memo: approving work on Claude sign-up for our connector

**To:** Head of product
**Decision needed:** whether to start the project

**What we would gain.** People without an account could create one with Claude at the moment they add our connector in Claude.

**Maturity.** The feature is part of signing in with Claude, which Anthropic classifies as a Beta Service. That means prerelease software. Endpoints, parameters and behavior can change during the beta, and it might not be suitable for production use. We should plan engineering time for such changes.

**Terms.** It is provided under our agreement with Anthropic, such as the Commercial Terms of Service, and under the Service Specific Terms. Whoever signs off should read both.

**Organizational prerequisites and where we stand.** These are four of the requirements; the technical ones are tracked separately.

| Requirement | Status |
|---|---|
| A Verified connector listing (Community doesn't qualify), published, with one server address | Met |
| The Admin role in a Claude Console organization | Met: Dana holds it |
| For testing and review, a Console Admin managing the listing on claude.ai with the same Claude account | Open: Luis manages the listing and isn't an Admin |
| A homepage on a domain that we can prove we control | Met |

**Our login vendor.** A vendor hosts our authorization endpoint and login page. That arrangement is allowed as long as we control both, which we still need to confirm.

**Recommendation.** Approve once the listing is managed by a Console Admin and vendor control is confirmed.